**Questions and answers about League and Claude**

**What does League do?**
League makes the consumer health experiences that health plans and providers offer to their members. It is a medium-sized North American healthcare company with almost 12 years of work on benefits navigation, care programs and member apps, which run on protected health information.

**What was the Accelatron?**
The Accelatron was a 48-hour company event that League held in March. "It was not a hackathon," said Dan Galperin, CTO and co-founder. "The brief was: go into your backlogs, take real problems, and see if you can get from the backlog to production in 48 hours." According to Anthropic's case study on League, teams shipped real fixes and features that week, and the event established that speed as the new normal.

**Did League order non-engineers to use Claude?**
The case study says adoption outside engineering needed no mandate. Colleagues asked for access after seeing in Slack the results of tasks that the chief operating officer had scheduled Claude to run overnight. Finance staff automated more than 60 of their own processes. A designer who kept spotting UI bugs mentioned never having opened a pull request and was told to ask Claude to open one; designers have shipped fixes directly since. "Everyone is becoming a product developer," Galperin said.

**What changed for League's customers?**
One implementation was delivered two months ahead of schedule, the case study reports. League also built a working demo agent in days for a health plan that had to coordinate non-emergency medical transportation across tens of thousands of member requests. "Before, we would show up with a PowerPoint or a Figma prototype," Galperin said. "Now we're showing up with the working prototype."